**Post-incident review: a Claude Haiku 5.5 chat app that forgot its fallback model**

*What happened.* Our programming-help chat runs on Claude Haiku 5.5 (`claude-haiku-5-5`) through the Claude API and the Python SDK. A refusal is a response whose `stop_reason` is `"refusal"`, meaning the model declined the request. Server-side fallback is not available for Claude Haiku 5.5, so getting another model to answer is our code's job. We wrote a loop that resends a refused request to Claude Sonnet 5.5 (`claude-sonnet-5-5`). The loop worked for single turns, but the next user message in the same conversation went back to `claude-haiku-5-5`, because the model name was a constant in our handler.

*Cause.* Handling a refusal in application code takes three steps: notice the refusal, pass the request to a second model, and leave the conversation on that second model. We built the first two and skipped the third.

*Fix.* The final response names the model that produced it. After a Haiku refusal and a Sonnet answer, this line prints `claude-sonnet-5-5 end_turn`:

```python
print(response.model, response.stop_reason)
```

We now save `response.model` on the conversation record and pass the saved value as `model` on every later turn.

*Cost finding.* The review also showed an expense that our estimate had missed. A retry on a different model starts with a cold prompt cache, so the prompt is written to the second model's cache, and that write costs money. Fallback credit removes the cost, but it applies only on models that return a token to redeem.

*Follow-up items.*
1. Add a test that opens a conversation, simulates a refusal from the first model, and asserts that turn two uses the stored model.
2. Check, for each model in the chain, whether it returns a fallback credit token, and redeem the token where one comes back.